**The half minute after clicking Add for a Claude Enterprise key**

A wait of up to 30 seconds can follow **Add** while Claude Enterprise checks a new customer-managed encryption key (CMEK). A failed check shows **The encryption key couldn’t be added.**, which calls for finding the cause and trying again. A passed check means that data written from that point forward is protected by your key. In that case you click **Done** once the dialog says **Encryption key configured.**